Someone who wants to check visitors, pageviews, top pages, referrers, countries, goals or funnels for a site tracked in the web analytics platform Savri can ask Claude for that traffic data. From the same chat, conversion goals and funnels can be created or deleted. Both kinds of work run through a set of 15 tools, which the Savri Claude Connector makes available to Claude.